To let a scheduled task send files to an organization-deployed (managed) MCP server or save files from it, a user may only need to approve an exchange elsewhere: open a task or a local Code session, ask Claude to exchange a file with the same server, and approve. In Claude Desktop on 3P 19.56994.0 or later, this is the route when the administrator has left `mcpScheduledTaskApprovalLifetimeDays` unset. It doesn't help unattended runs where `mcpPersistentAlwaysAllowEnabled` is set to `false`, because the approval then lasts only as long as the session and those runs exchange no files.